# How to enable Claude Code session sharing for an organization

This guide is for Owners of a claude.ai organization whose members want to share Claude Code sessions by link. An organization with sharing turned off is one of the two reasons a session can't be shared. The other reason is that the server refuses that specific session, which is a separate problem from the one handled here.

**What members report.** Two complaints point to the organization setting. One member finds **Share** dimmed, with the text "Sharing is disabled by your organization." Another says that a link shared earlier no longer opens for colleagues, which happens to shared session links when the setting is off.

**Steps**

1. Go to **Organization settings > Data and privacy**, at claude.ai/admin-settings/data-privacy-controls.
2. Turn on **Share cloud sessions**.
3. Ask the affected members to try **Share**, or the earlier link, again.

**What the setting covers.** Its name mentions only cloud sessions, but its reach is wider. Remote Control sessions, in which a member continues a local session from another device, also need **Share cloud sessions** turned on before they can be shared. An organization that works mainly with Remote Control therefore needs the same switch.

**Before turning it off.** Switching the setting off affects links that members have already sent as well as new attempts to share. For a link that stopped opening for this reason, the fix is for an Owner to turn the setting back on.

**Where it may not be enough.** Under some compliance configurations, members can't share sessions even with **Share cloud sessions** on.